**Q: My folder is completely empty. I assume I have to make the task file and grab the dashboard myself before running `/start` in Anthropic's productivity plugin, right?**

A: No, the `start` skill tells Claude to create what is missing. If `TASKS.md`, the task list, doesn't exist, Claude is instructed to create it with the standard template from the plugin's task-management skill. If `dashboard.html`, the visual UI, doesn't exist, Claude is instructed to copy it from the plugin's own files at this path:

```
${CLAUDE_PLUGIN_ROOT}/skills/dashboard.html
```

Both files are placed in the current working directory. The productivity plugin is published in the anthropics/knowledge-work-plugins repository on GitHub.